**Why does `/copy` in Claude Code sometimes ask me what to copy? I always want the whole answer.**

That prompt is the `/copy` picker. By default, when the response contains code blocks or blockquotes, `/copy` shows it so you can choose one block or the full response. The behavior comes from the global config key `copyFullResponse`, a Boolean that defaults to `false`.

Set it to `true` in `~/.claude.json` and `/copy` copies the full response every time, without the picker:

```json
{
  "copyFullResponse": true
}
```

Claude Code ignores this key if you put it in `settings.json`.